Code that gives Claude a fixed budget of tokens to reason with relies on a deprecated Claude API feature, one associated with earlier Claude models. Its name is extended thinking. The fixed budget is what sets it apart from adaptive thinking, in which Claude determines how much reasoning a given request needs.